**Q: Opus 4.5 with `budget_tokens` on Azure-hosted Microsoft Foundry?**

*It works for us on the Claude API, so I expected the same list of models there.*

The list is shorter. For Microsoft Foundry hosted on Azure, extended thinking through the Messages API is listed as available for one model, Claude Haiku 4.5. Extended thinking is the legacy mode enabled with `thinking.type: "enabled"` and a `budget_tokens` value.

Amazon Bedrock has the same single entry, Claude Haiku 4.5. Don't confuse it with Amazon Bedrock (bedrock-runtime), which is tracked separately. If you need a thinking budget on Claude Opus 4.5, it is listed as available on the Claude API, Amazon Bedrock (bedrock-runtime), Claude Platform on AWS, both Google Cloud offerings, and Microsoft Foundry hosted on Anthropic.